`OfText` is the field of `anthropic.BetaToolResultBlockParamContentUnion` that carries a text result from a handler in the Claude API Go SDK's beta tool runner. In an approval-gated email handler it appears on the success path. Once the approval check has passed, the handler does the work. A failure returns an empty union with `err`, and a success returns an `anthropic.BetaTextBlockParam` with a `nil` error.

```go
if err := sendEmail(input.To); err != nil {
    return anthropic.BetaToolResultBlockParamContentUnion{}, err
}
return anthropic.BetaToolResultBlockParamContentUnion{
    OfText: &anthropic.BetaTextBlockParam{Text: "sent to " + input.To},
}, nil
```